While testing a bug-triage agent built on Claude Managed Agents, a developer prints raw session events to her terminal and has started a throwaway script for approving the agent's tool calls. She would like to watch a session and answer those requests in one place.

The Anthropic CLI (`ant`) has a command for this, under its `beta:sessions` group:

```
ant beta:sessions connect
```

It is an interactive session viewer. It has keybindings, and it presents a prompt to allow or deny tool calls, which is the job her script was meant to do.

Adding the `--web` flag provides a local viewer. That viewer has its own rules for its URL and for how long it lives, so she should read them on the command's page at platform.claude.com before relying on a link staying valid.